Organizers of a charity run sketch course routes with Claude, and after five revisions one of them wants to go back to the second route and take it along the river instead. The developer saved every response `id` and planned to jump to the old one.

Message threads, the Claude API beta (header `message-threads-2026-08-12`) behind this app, don't allow that. A thread is append-only, and each response `id` works as `previous_message_id` a single time. The second route's `id` was used up when the third was requested, so continue requests always point at the newest `id`.

To branch or edit, open another thread. From the app's own copy of the conversation, take the messages through the second route, add the river request, and send them with `"thread": {"type": "create"}` plus `system` and `tools`. Continue that branch from its response `id`.